**Q: I think the Claude directory dashboard has a bug. I summed the calls in my connector's Usage by product table and got far less than the Tool calls (30d) card. Shouldn't they match?**

No, the two numbers aren't expected to agree. At claude.ai/directory/manage, the **Tool calls (30d)** card counts `tools/call` requests that Anthropic received for your published remote MCP server over the last 30 days. The per-product table differs in four ways:

- Its window is 7 days instead of 30.
- It drops low-volume rows, meaning products with fewer than 50 calls.
- It displays only a fixed set of Claude surfaces.
- It leaves out Anthropic's internal monitoring traffic.

The metrics are also in beta, computed daily, and up to 24 hours behind.